# Incident review: the deploy bot that stopped listening

**Context.** A Python client used async tools in Claude Managed Agents (beta, header `managed-agents-2026-04-01`) to run a custom `deploy` tool in the background while the agent drafted a release note.

**Symptom.** The bot left its event loop while the deploy was still in progress, and the agent's report on the outcome was never printed.

**Cause.** The loop broke on every `session.status_idle` event. A session can report idle with the stop reason `requires_action`, which means that a tool call is waiting on the client. The turn is still under way at that point. The stop reason that marks a finished turn is `end_turn`.

**Fix.** The loop now inspects `event.stop_reason.type`. It also opens the stream before it sends the first `user.message`, which is the correct order for starting a turn. `send_message` and `start_deploy_thread` are the bot's own helpers.

```python
with client.beta.sessions.events.stream(session_id) as stream:
    send_message("Deploy main to staging.")
    for event in stream:
        match event.type:
            case "agent.custom_tool_use" if event.name == "deploy":
                start_deploy_thread(event.id, event.input)
                send_message("While that runs, draft the release note.")
            case "agent.message":
                for block in event.content:
                    if block.type == "text":
                        print(block.text)
            case "session.status_idle":
                if event.stop_reason.type != "requires_action":
                    print(f"Session idle: {event.stop_reason.type}")
                    break
            case "session.status_terminated":
                break
```

The four branches start the tool, print the agent's text, judge an idle event by its stop reason, and exit when the session terminates.

**Remaining risks.** This loop is built for one `deploy` call, a session with no budget, and no other call waiting on the client. It has no handling for a stream that ends early, so that work is an open action item. It also runs the tool without reading the call's permission outcome, which is acceptable only while `deploy` is on `always_allow`.